Developers reaching Claude through Claude Platform on AWS, through Claude Models on Google Cloud (Anthropic managed), through Microsoft Foundry (hosted on Anthropic) or directly through the Claude API all have stable access to reusable, on-demand packages of expertise. On each of those four platforms the feature is Agent Skills. Foundry carries two limits: deployments must be Hosted on Anthropic, and the endpoint that downloads a skill version is not supported.